An engineer on a news-summarizing service plans capacity by counting one request per backup attempt. During busy hours the backup model's per-minute allowance runs down sooner than that count predicts.

The service sends `speed: "fast"` and relies on server-side fallback, in which the Claude API retries a refused request on another model. One case costs double: an attempt that is refused at fast speed and then runs at standard speed counts as two requests against that model's requests-per-minute limit. Thirty such attempts in a minute use sixty requests of the limit.

The capacity plan should therefore count two for each attempt that takes this path. If backup summaries do not need fast speed, the engineer can name the fallback models and set `speed` to `"standard"` on each entry, so those attempts run at standard speed. With `fallbacks: "default"`, no entry can set `speed`.